**Unresolved import for `Upload`**

*So I figured all the types lived in one module and added `Upload` to my `anthropic::types::messages` import, next to the block types. Where is it really supposed to come from? This is the Anthropic Rust SDK, and I'm uploading a PDF to the Files API.*

`Upload`, the type that describes a file you are about to send, is imported from the crate root. The content block types `ContentBlockParam` and `DocumentBlockParam` are the ones that come from `anthropic::types::messages`. That makes two `use` lines:

```rust
use anthropic::Upload;
use anthropic::types::messages::{ContentBlockParam, DocumentBlockParam};
```

The first line gives you `Upload::from_path` and `Upload::from_bytes` for preparing the file. The second gives you `DocumentBlockParam::from_file_id` for referencing the uploaded PDF and `ContentBlockParam::text` for the question that goes with it.